The push notification tool, added in Claude Code 2.1.110, lets Claude send mobile push notifications. It works when two things are both enabled: Remote Control and the "Push when Claude decides" config. The same version made three commands, `/context`, `/exit` and `/reload-plugins`, work from Remote Control clients, which are the mobile and web clients.